Marisol runs a small bakery and has read plenty of tips about prompting, but she has never tried them on work she cares about. She wants guided practice while she rewrites her wholesale catalog with Claude.

The Claude Academy course "AI Fluency: Framework Foundations" has a lesson built for this, on the Description-Discernment loop. Description is the skill of telling Claude clearly what you need, and Discernment is the skill of evaluating what comes back. In the lesson, learners apply both skills to a real project, the one they planned in Lesson 5 of the course, and practice productive feedback loops with Claude. The stated goal is to create results through human-AI collaboration that exceed what either could achieve alone. Marisol would plan the catalog as her course project and then work through its tasks with Claude.